No beta header is needed for file operations on the Claude API, because the Files API has left beta. A team starting a new Go project should first check that its Claude API Go SDK is at 1.65.0 or newer, which this header-free access requires. With that version in place, file calls go through `client.Files`, as in this upload of an already opened PDF named `report`:

```go
uploaded, err := client.Files.Upload(ctx, anthropic.FileUploadParams{
    File: anthropic.File(report, "report.pdf", "application/pdf"),
})
```